**Q: Are a user's custom instructions and profile details encrypted with our key on Claude Enterprise?**

Neither is. When a Claude Enterprise organization uses a customer-managed encryption key (CMEK), account data for its users stays encrypted with Anthropic's key. Account data includes names, email addresses, profile pictures and device names.

Two kinds of instructions also remain under Anthropic's key: Cowork **Global instructions** and the **Instructions for Claude** section of Personal preferences. These are set at the account level and shared across all of a user's organizations, so they aren't specific to yours. Both features stay available to members under CMEK.